# Claude's part and the human's part in the Migration Kit's gap inventory step

The Claude Code Migration Kit's prompt `prompts/02-gap-inventory.md` divides authority between Claude and the person running the migration. Two artifacts are involved: the rulebook (RULEBOOK.md), which holds default translation rules, and the gap inventory, a table recording what those defaults won't cover. Claude may change the inventory, while rulebook changes stay with the human.

| Matter | Claude is told to | The human |
|---|---|---|
| Announcing the inventory | Place it at a fixed, committed path and queue a rulebook rule delegating gap decisions to it by path | Applies that rule with the first amendment batch |
| An entry refuted with evidence | Revise once and resubmit; if still contested, mark it UNKNOWN with a question instead of guessing | Answers the question |
| Conflicts from the joint audit | Write each with a proposed fix; apply confirmed inventory-side fixes; queue rulebook changes | Receives the queued rulebook changes |
| Starting implementers | Stop and report | Signs off first |

The delegating rule exists because the rulebook is how every implementer finds out the inventory exists. Claude is told never to apply it.

The joint audit runs once every site has a row. Adversarial agents read the inventory and rulebook together in search of contradictions, such as a row the rules would translate wrong or a rule no row exercises. A conflict has to name the rule, the row and the concrete translation that goes wrong.

Claude's closing report shows the counts, the UNKNOWN rows and the conflict list. It ends with an estimated duration for the next step, the stress test, in wall-clock and active-attention minutes derived from the row counts. No implementer starts until the human signs off.